"What do we roll back to if this breaks?" asked the reviewer of a change ticket at a fleet-maintenance software vendor. The ticket would stop an AWS account from using any model that stores requests or responses, and nobody remembered the existing setting.

When you set up zero data retention (ZDR) for end customers on Amazon Bedrock, note the account's current data retention mode before you set it to `none`. On the `bedrock-runtime` endpoint, this AWS CLI command shows it:

```bash
aws bedrock get-account-data-retention --region us-east-1
```

Keep the value, because you might need to set it again. If a later test request to a model returns a `ValidationException` about the retention mode, you restore the earlier mode and contact your Anthropic account team. The retention-mode step is done in each AWS region that you use, and only in accounts that have ZDR.